**Briefing: foreign geometry and CAD provenance in Claude for Manufacturing**

*The risk.* According to the CAD adapter reference of the Claude for Manufacturing plugin, the Fusion add-in can hold on to an earlier script and append it to each later call until Fusion is restarted. A write may then produce geometry that nobody asked for, and read-only calls may fail with "cannot modify." The script side offers no remedy, so the reference directs Claude to stop and ask the user for a restart.

*The control.* Because a replayed script can land geometry from an earlier call, every design or CAM step is wrapped in a document integrity check. A read-only listing of all bodies and sketches is taken before the step, and a fresh document should show none. A second read-only listing follows the step. Each new body and sketch must be one the step created, by name; anything else counts as foreign geometry, and the step fails.

*Escalation.* Foreign geometry in a fresh document indicates that the add-in is replaying. The user is told to restart Fusion, and no retry happens until that is done.

*What is recorded.* The outcome is written to the geometry estimate's `document_integrity`, with both lists when foreign geometry is found. A clean result is recorded as well, and "Not checked" is reported as a result.

*Provenance.* A second field, `cad_backend`, accompanies every output that came from CAD, on the geometry estimate and on the variant manifest alike. Its value is `fusion`, or `none` for hand-authored work. The reference reasons that an absent value cannot be distinguished from an unchecked record, and that records need the field in place before a second CAD connector arrives and they are filtered on it.